**Leaving production traffic on a deprecated Claude model**

*My manager's view: our Claude model is marked deprecated, but calls still succeed, so nothing changes until it's switched off. Any counterargument?*

Your manager is right that calls succeed. "Deprecated" is Anthropic's term for a model that remains functional but is no longer recommended, with a replacement named and a retirement date assigned. The counterargument is reliability: Anthropic warns that deprecated models are likely to be less reliable than active ones, meaning the models it fully supports and recommends.

For production traffic, the wait therefore has a cost before the retirement date arrives. Moving the workload to an active Claude model is how you keep the highest level of support and reliability. After retirement, the requests fail outright.